**Q: I just cloned the repo for Anthropic's Sandbox Runtime and want to find my way around. Where does everything live?**

The Anthropic Sandbox Runtime (srt) keeps its code under `src/`. Library exports are in `index.ts`, and `cli.ts` is the entrypoint of the `srt` command. The `utils/` folder holds shared helpers: `debug.ts` for debug logging, `settings.ts` for reading settings, `platform.ts` for platform detection and `exec.ts` for command execution.

The implementation itself is in `src/sandbox/`. There, `sandbox-manager.ts` is the main manager, `sandbox-schemas.ts` holds the Zod validation schemas, and `sandbox-violation-store.ts` tracks violations. Network filtering is done by `http-proxy.ts` (HTTP/HTTPS) and `socks-proxy.ts` (SOCKS5). Each platform has its own file: `linux-sandbox-utils.ts` for bubblewrap, `macos-sandbox-utils.ts` for sandbox-exec and `windows-sandbox-utils.ts` for srt-win sandboxing.